**I like Auto mode, but there's one connector tool I want to confirm myself every time. Do I have to ask IT?**

Not on Claude Desktop on 3P 20.12914.0 or later, where Auto mode is available. If the MCP tool has no entry in your organization's `toolPolicy`, open the server's page and set the tool to **Always ask**. Claude then checks with you before each call to it, even in Auto mode and in bypass permissions mode (the **Skip all approvals** mode).

Consider your scheduled tasks before you switch it on. A scheduled run that calls the tool waits for you, unless you have allowed the tool for that task.